Creative studio review rooms are the fourth of five macOS Video SDK scenarios in the Zoom plugin, a partner-built Claude plugin in the anthropics/knowledge-work-plugins GitHub repository. The rooms offer high-quality desktop video previews together with remote collaboration. Controls in this scenario are role-based, and three roles are named: speakers, producers, and reviewers.